**I pay Anthropic for Claude Max on my own card, bought on the website. If I shut my personal account with "Start fresh," do I have to cancel Max first?**

You don't. "Start fresh" is the choice, under Settings > Account > Close your personal account in a Claude Team or Enterprise organization account, that closes your personal account without moving any work. A paid plan bought directly from Anthropic (Pro, Max, or Ultra, not through a mobile app) is canceled for you when you use it, and you get a prorated refund. App store purchases work differently. For Google Play, Anthropic asks Google Play to cancel, and you should check that it happened. For the Apple App Store, you cancel in your Apple ID settings yourself.